"Which approach do I try first?" asks the developer of a chess-club app whose coach bot rereads the same long openings guide on every question. She has seen examples with markers scattered through the request and does not want to guess at positions.

The recommended starting point for prompt caching in the Claude API TypeScript SDK is automatic caching. One field, `cache_control: { type: "ephemeral" }`, goes at the top level of `client.messages.create`, beside `model` and `max_tokens`. The last cacheable block in the request is then cached without her choosing it.

```typescript
const response = await client.messages.create({
  model: "claude-opus-5-6",
  max_tokens: 16000,
  cache_control: { type: "ephemeral" },
  system: openingsGuide,
  messages: [{ role: "user", content: "Explain the main idea of this opening" }],
});
```

Caching matches on the request prefix, so the guide has to stay byte-identical between calls. Per-block markers remain available if she later needs finer control.